**Annotated listing: the two loops of a lossless Managed Agents reader**

The TypeScript below reads a Claude Managed Agents session after a reconnect. The letters mark the lines on which correctness depends.

```ts
const seenEventIds = new Set<string>()
const stream = await client.beta.sessions.events.stream(session.id) // A

for await (const event of client.beta.sessions.events.list(session.id)) {
  if (!event.processed_at) continue // B
  seenEventIds.add(event.id)
  handle(event)
}

for await (const event of stream) {
  if (!('id' in event)) continue // C
  if (!seenEventIds.has(event.id)) { // D
    seenEventIds.add(event.id)
    handle(event)
  }
  if (event.type === 'session.status_terminated') break // E
  if (event.type === 'session.status_idle' && event.stop_reason.type !== 'requires_action') break // E
}
```

**A.** The stream is opened before the history is fetched. It buffers server-side while the first loop works through the complete history, and the set of IDs removes the overlap when the second loop catches up.

**B.** A history entry with no `processed_at` timestamp is still queued. The stream will send it after it has been processed, so its ID stays out of the set. Recording it here would cause that later delivery to be treated as a duplicate.

**C.** Live previews arrive without an `id`, so they are dropped before the set is consulted.

**D.** The duplicate check wraps `handle()`, your own event handler, and nothing else. Rewriting it as an early `continue` for seen IDs would jump past the exit tests, and a terminal event that had already appeared in the history would leave the loop running forever.

**E.** There are exactly two exits: the session was terminated, or it went idle with a stop reason other than `requires_action`. Both tests run for every event that has an `id`, new or already seen.